An astronomy graduate student switches between a shared observatory PC and her own laptop, carries scripts on a USB stick, and walks back to the office at night to see whether a simulation finished. Claude Science (beta) in Claude fits this routine. There is nothing to install, code runs in the cloud by default, and work done in Claude follows her from one computer to the next. It works alongside the chats, skills, and connectors she already has in Claude.

For the simulation, she can start a long job on her server or cluster, then check on it from the Claude mobile app. On Team and Enterprise, an admin may need to turn on some of these features, and some aren't available to every organization.